**Q: I have a Zoom user OAuth token and the Zoom plugin for Claude. What are the steps to get my first result back from the bundled Zoom MCP server?**

The quick start in the plugin's `zoom-mcp` skill (anthropics/knowledge-work-plugins) has four steps. First, export the token that the bundled connector expects:

```bash
export ZOOM_MCP_ACCESS_TOKEN="your_zoom_user_oauth_access_token"
```

Second, enable or restart the plugin so that Claude restarts the bundled MCP server definition. Third, verify discovery by confirming the client can see `recordings_list`, `search_meetings`, `get_meeting_assets` and `get_recording_resource`. Fourth, run a first useful call, such as listing your own recordings over a date range:

```text
recordings_list
  userId: "me"
  from: "2026-03-01"
  to: "2026-03-06"
  page_size: 10
```